The undo-bulk-edit skill, part of the Claude marketplace plugin Bulk Edit Listings for Etsy, reverses a bulk edit of Etsy listings. It puts back the old prices, tags or materials. The skill is meant for moments when a seller says undo, revert or go back, or says that a bulk change was a mistake.